**My JSON keys are snake_case and my Go fields are CamelCase. How do the schema and the struct line up when using Claude structured outputs with a raw schema?**

Struct tags connect them. In the Claude Go SDK, write each property as a `map[string]string`, list `"required"` as a `[]string`, and set `"additionalProperties"` to `false`. Then give each struct field a tag matching its schema key:

```go
type Lead struct {
	PlanInterest string `json:"plan_interest"`
}

schema := map[string]any{
	"type": "object",
	"properties": map[string]any{
		"plan_interest": map[string]string{"type": "string"},
	},
	"required":             []string{"plan_interest"},
	"additionalProperties": false,
}
```

The schema goes in the `Schema` field of `anthropic.JSONOutputFormatParam`, and true/false fields use `"boolean"` in place of `"string"`. The JSON arrives as the text of an `anthropic.TextBlock`, which a type switch over `message.Content` finds:

```go
for _, block := range message.Content {
	switch variant := block.AsAny().(type) {
	case anthropic.TextBlock:
		var lead Lead
		json.Unmarshal([]byte(variant.Text), &lead)
	}
}
```